**Will Claude resize a 1200×1200 product photo?**

*I keep seeing "visual tokens" mentioned and don't know how to work out where my image stands.*

A visual token covers one 28×28 pixel patch, and the total is `⌈width / 28⌉ × ⌈height / 28⌉`, with each division rounded up. Claude compares that figure with the model's visual token budget when deciding whether to resize. In Python:

```python
import math


def count_image_tokens(width: int, height: int) -> int:
    return math.ceil(width / 28) * math.ceil(height / 28)
```

Your photo costs 43 × 43 = 1,849 tokens. That exceeds the standard tier's 1,568, so a standard-tier model resizes it, while a high-resolution-tier model (4,784) leaves it alone. A 1000×1000 version costs 36 × 36 = 1,296 and fits both. The edge limit is checked as well.